# Five mistaken beliefs about Managed Agents permission policies

Claude Managed Agents (beta) attaches a permission policy to tools to govern which calls can run. The three policies are `auto`, `always_ask` and `always_allow`. Each belief below is wrong, and the correction follows it.

**"With `auto`, a human sees every call."** Under `auto`, the server makes the determination: it allows the call, denies it, or asks you. A call can therefore run with no approval at all. When a person has to sign off on each call, the policy is `always_ask`, which holds every call until you approve it.

**"`auto` is a niche option that adds to the bill."** It is the policy to use for most tools. On Anthropic-hosted Claude Managed Agents, the checks that `auto` performs aren't billed.

**"A strict policy removes a tool."** A policy decides only when an enabled tool runs. A tool under `always_ask` is still part of the agent and runs once you approve the call. Taking the tool away from the agent entirely means disabling it.

**"Updating the agent tightens the sessions that are already running."** A running session keeps the toolset configuration it was created with. An agent update reaches only the sessions created after it. Changing the policies of an existing session is a separate step: update that session's tools.

**"A transcript disappears when the work is finished."** Sessions are stateful resources, and their transcripts persist until you delete them. Managed Agents isn't eligible for zero data retention (ZDR). The one exception is self-hosted Managed Agents under Legacy ZDR.